**Q: Isn't the advisor thing just a Claude Code feature? I'm calling the API directly.**

It isn't limited to Claude Code. The advisor strategy, in which the model running the loop (the executor) consults a stronger model for plans and corrections, can be turned on in three places:

- **Direct requests:** add the advisor tool to your request. The tool is a beta feature.
- **Claude Managed Agents:** give the session an advisor.
- **Claude Code:** escalate hard decisions with the advisor tool.

For your case the first applies. Expect the tool's definition to add about 1,000 prompt tokens per request even when the executor never consults, and measure the consult rate on your own tasks, because an advisor can help only when it is actually called.